**Q: A teammate told me plugin lookups need a special beta header or they fail. Is that true?**

No, the beta header is optional. On Get Plugin (`GET /v1/organizations/plugins/{plugin_id}`), the Claude Enterprise Plugins API accepts `anthropic-beta: ce-plugins-2026-09-01` but doesn't require it. One rule applies when you drop it: the request then has to include the `anthropic-version` header. A request in that form looks like this:

```bash
curl https://api.anthropic.com/v1/organizations/plugins/$PLUGIN_ID \
    -H 'anthropic-version: 2026-10-21' \
    -H "Authorization: Bearer $ANTHROPIC_API_KEY"
```

Code that already sends the beta header can keep doing so, since it is still accepted. A request that sends neither header breaks the rule.